**If someone calls `client.leave()` in the Zoom Video SDK for Web, does the whole session shut down for everybody?**

Not with the plain call. `await client.leave()` removes only the caller, and the other participants stay in the session. Ending the session for all participants takes the same method with `true` as its argument, and only the host can do that. The Zoom plugin's video-sdk/web skill, part of a partner-built plugin in Anthropic's knowledge-work-plugins repository, shows the two forms together:

```javascript
// Leave session (others stay)
await client.leave();

// End session for ALL participants (host only)
await client.leave(true);
```

An ordinary Leave button therefore uses the first form, and an "end for everyone" control for the host uses the second.